A finance controller is asked to sign off on a rollout of AI agents. He wants to know whether their spending can be capped. His counterparts in other departments ask what each agent is allowed to touch and whether its actions can be reviewed later.

Asana's Claude Marketplace listing covers these points under built-in governance. It says every agent gets four things: an identity, scoped permissions, spend limits, and an audit trail. Spend limits speak to the controller's question, scoped permissions restrict what an agent may do, and the audit trail is the record for later review. The controls apply to every agent.

The listing states the reason for the controls directly: they are there so that IT, Legal, and Finance can say yes.